**When a monitoring platform takes only its own format**

Some monitoring platforms ingest nothing but their own data format. That is a mismatch for telemetry exported by Claude Desktop on a third-party provider (3P), whose receiver has to handle both the protobuf and the JSON forms of OTLP over HTTP. An admin in this position places a component between the app and the platform to receive the export and forward it. That component is an OpenTelemetry Collector.